**Decision guide: which Claude option fits a mission-driven organization?**

*First, is the organization eligible for Claude for nonprofits?* The answer depends on its type.

| Organization | Eligible |
|---|---|
| 501(c)(3) organization or international equivalent | Yes |
| K–12 school | Yes |
| Qualifying healthcare organization | Yes |
| Higher education institution | No |
| Healthcare system | No |
| Government agency | No |
| Political campaign | No |

Two pairs are easy to confuse. An elementary school can qualify while a university cannot, and a qualifying healthcare organization is eligible while a healthcare system is not.

*Next, how many people will use Claude?*

- **One person.** An individual user can access Claude Pro at $20/month.
- **Two to four people.** An organization with fewer than five employees is large enough for the Team plan at nonprofit pricing, because that plan starts at 2 seats.
- **A larger staff.** Nonprofit pricing exists on both the Team and Enterprise plans, and the minimum for teams under 150 is 2 seats.

*Does nonprofit pricing mean fewer models?* No. The nonprofit-priced Team plan carries the same models as the standard Team plan, and the nonprofit-priced Enterprise plan matches the standard Enterprise plan.

*Where should staff start learning?* The AI fluency for nonprofits course teaches responsible AI adoption, shows practical examples of use, and offers guidance on implementing AI across an organization. Finishing it earns a completion badge that can be shared. Small organizations can pair the course with the use case library to get started.